With the beta header `output-300k-2026-03-24`, batch requests to Claude Sonnet 5.5 in the Claude API get a higher output limit. Claude Sonnet 5.6 ignores the header, so sending it unlocks nothing on that model. If a Claude Sonnet 5.6 batch request still sets `max_tokens` above the standard limit, it returns an error, header or not. The parameter is spelled `maxTokens` in the Java and PHP SDKs and `MaxTokens` in the C# and Go SDKs. Code that sends the header needs its batch output kept within the standard limit after migration.